Security scanning for MCP skills covers third-party Anthropic Directory connectors that you add on claude.ai. An MCP skill is a skill that an MCP server provides alongside its tools. For these connectors, a skill version can load in Claude Code only after Anthropic's scan finishes, and a version that fails the scan is blocked. An exception applies in some organizations, including those with zero data retention or customer-managed encryption keys: there, connector skills load without a scan after an Owner turns on the **Skills over MCP** setting.